**Is there anything to look for in the sandbox container's logs after enabling files?**

*I've only been watching `cma-server` on our Docker Compose stack for self-hosted Claude Managed Agents.*

Yes, the sandbox service has its own line to confirm. After the restart that turns on the Files API (in preview), run:

```bash
docker compose logs sandbox
```

The output should include `sessions get their files under /mnt/session`. That is one of two checks. The other is the server's startup test of the file store, which should report `the file store works: the server wrote, read and deleted an object` in the `cma-server` logs. Leave your clients stopped until both have passed, then start them again.